**`anthropics/claude-code-action@beta` and the move to v1**

`anthropics/claude-code-action@beta` is the beta reference for the Claude Code GitHub Action, and workflows still using it should be updated to v1. Start by changing `@beta` to `@v1` in the `uses` line. Three more steps follow: remove the `mode` input, replace `direct_prompt` with `prompt`, and move CLI options into `claude_args`.

```yaml
# Before
- uses: anthropics/claude-code-action@beta
# After
- uses: anthropics/claude-code-action@v1
```